The TTL of a Claude API prompt cache entry, meaning its lifetime, begins when the request that writes or reads the entry starts. The end of the response is not the reference point, so time spent generating output uses up part of the lifetime. Under the default 5-minute cache, a response that takes 4 minutes to stream leaves about 1 minute: a follow-up request reusing the same cached prefix must start within that minute after the response completes.